**Turning prompt suggestions on or off in Claude Code**

Someone who preferred to work without prompt suggestions, or wanted them back, got a switch for it on December 16, 2025, in Claude Code 2.0.71. The toggle was placed in the `/config` command. That version also made the command reachable under an alias, so typing `/settings` led to the same place.